Byte-identical prefixes are what Claude API prompt caching rewards, and serialization is an easy place to lose them without any error. Python code that loops over a `set` to build prompt text is non-deterministic, so the bytes can differ between requests; avoid such loops in anything feeding the prefix. Dictionaries dumped to JSON unsorted carry the same risk. The fix for them is one argument, `sort_keys=True`:

```python
system = instructions + json.dumps(d, sort_keys=True)
```